`config.cloud.networking` is the path to the network settings of an `anthropic_beta_environment`, the resource in the Anthropic Terraform provider (beta) that describes the isolated cloud container where a Claude Managed Agents agent's tools run.

```hcl
resource "anthropic_beta_environment" "sandbox" {
  name = "quickstart"

  config = {
    cloud = {
      networking = {
        limited = {
          allow_package_managers = true
        }
      }
    }
  }
}
```

With this value, the container reaches package registries and code hosts only. The limit extends to web search and web fetch, which return no results or pages when no `allowed_hosts` are set.